`workspace_role`, as a body parameter of the Claude API's beta Create Workspace Member endpoint, has the type `BetaNoBillingWorkspaceRole` and sets the role of the user being added to the Workspace. Four values are accepted:

- `"workspace_admin"`
- `"workspace_developer"`
- `"workspace_restricted_developer"`
- `"workspace_user"`

One Workspace role is unavailable in this request: the parameter cannot be set to `workspace_billing`.